# Decision guide: one Claude Approvals policy file or several

A Claude Approvals policy file is a list of rules, each pairing `paths` with the requirements for pull requests that change those files. It determines who must approve and when Claude may approve. The rules can live in one file or be spread across directories.

**One set of rules for the repository.** Save `.claude/approvals.yml` in the repository root and merge it into the default branch, which is where Approvals reads policies. A file called `.claude/approvals.yaml` serves in places where the `.yml` name is absent.

**A directory needs its own rules.** Add a `.claude/approvals.yml` inside it, for instance `services/billing/.claude/approvals.yml`. Write its patterns relative to that directory, so `api/**` reaches `services/billing/api/`. It can draw on the `locals` (reusable values) of the policy files above it.

**The directory should be more relaxed than the root.** That is permitted: the nearest policy file decides and may ask for less.

**Certain root rules must survive in such directories.** Mark them `nested: inherit` so that they still count, and enforce the root file, since an observing root's rules do not count there.

**The parent should bypass the nearer file.** Use `nested: bypass` in the parent policy file.

**Custom classifiers are involved.** Check each one before adding directory policies. If its `tools` list `reviewers` or `labels`, or it has an input without `merge`, it belongs only under `advisory` in an enforced rule with no `if`. Should a rule read its result, pull requests under a directory's policy file can show **Cannot evaluate: classifier outside advisory**.